An integration that only uses a REST `join_url` is not the same thing as one that embeds the Zoom Meeting SDK through Web Component View, so the embed path has to be confirmed before anything else. Apps built on wrapper platforms (Web, React Native, Electron) also need additional runtime and bridge checks. Both points belong to step 1, "Confirm Integration Surface", of the Web Component View preflight runbook in the Zoom plugin that Anthropic's knowledge-work-plugins repository hosts.